**`ASK_FIRST = KEYBOARD` leaves the mouse ungated**

`ASK_FIRST = KEYBOARD` makes a `confirm` approval function for the beta computer toolset (Claude Python SDK) prompt a person for `type`, `key` and `hold_key` only. `ASK_FIRST` is your set of tool names that need a human answer, and clicks aren't in it, so they run unasked. A set union adds them:

```python
KEYBOARD = {"type", "key", "hold_key"}
CLICKS = {
    "left_click", "right_click", "middle_click", "double_click",
    "triple_click", "left_click_drag", "left_mouse_down", "left_mouse_up",
}
ASK_FIRST = KEYBOARD | CLICKS
```

In the TypeScript SDK, where the two lists are arrays, write `new Set([...KEYBOARD, ...CLICKS])`.